**When to use `computer_batch` and `browser_batch`**

`computer_batch` and `browser_batch`, the experimental tools in Anthropic's computer use reference implementation that run several sub-actions in one call, are recommended when those sub-actions are self-contained and don't depend on each other's visual outcomes. Anthropic's May 13, 2026 examples are filling multiple fields in a form, chaining keyboard shortcuts, and scrolling and clicking a known target. It would avoid the tools in exploratory navigation, in error-recovery sequences, and in any workflow where "if action 1 fails I need to re-plan" is a real state.